Anthropic's research paper on Clio gives detailed information about the system's architecture and about the privacy evaluations that Anthropic performed. Clio is Anthropic's system for aggregated, privacy-preserving analysis of data. The paper also describes the different version of Clio that Anthropic uses to improve its safety systems, the one whose results can be linked back to individual accounts.